# Lab exercise: your first Claude Tag channel read in Python

**Goal.** Print the instructions that apply to Claude in one Slack channel, then identify which settings nobody has configured.

**Eligibility.** The Claude Tag API is a beta feature, with the beta header `experimental-claude-tag-2026-10-21`. Your organization must be on Claude Enterprise to use it.

**Setup.** Obtain the Enterprise Admin API key described in the Claude Tag API prerequisites and place it in the `ANTHROPIC_API_KEY` environment variable. Because this lab is an audit, `read:claude_tag` is the only scope it requires.

**Part 1.** Run this script with the Python SDK, replacing the sample `slch_` ID with your channel's ID. Claude Tag methods sit in the `client.beta.organization.claude_tag` namespace.

```python
import anthropic

client = anthropic.Anthropic()

channel = client.beta.organization.claude_tag.slack_channels.retrieve(
    "slch_011CZkZmRt4vNq8sHbYw2KdX",
    include_inherited=True,
)

print(channel.settings.instructions)
```

With `include_inherited=True`, the printed text is the channel's effective instructions. For a channel whose only instructions are the organization-wide "Be brief.", the script prints that sentence.

**Part 2.** A setting can be supplied by the channel, its workspace, or the Slack defaults set in claude.ai. The response's `sources` object records the origin of each one. Find the entries that read `{ "type": "default" }`, which mark settings left unset at all three levels.

**Sample result.** In one example channel, three settings had that source and showed built-in values:

| Setting | Value shown |
|---|---|
| `environment_id` | `null` |
| `reply_mode` | `null` |
| `guest_policy` | `{ "type": "restrict" }` |

Note from the last row that a built-in value isn't always `null`.